**Form.io plugin (Claude marketplace)**

The Form.io plugin is listed in the Claude marketplace as "Form.io MCP server + skill library." It packages three things. The first is the Form.io MCP (Model Context Protocol) server. The second is a library of skills that, according to the listing, covers every endpoint in the Form.io API. The third is guidance on the form JSON schema, meant for generating and editing Form.io forms and resources.